A logistics company runs its route-planning service on a cluster where SPIRE already gives each workload an identity, and the team wants that identity to grant access to the Claude API. Workload Identity Federation fits: the workload exchanges its JWT-SVID, the signed token SPIRE issues, for an Anthropic access token.

Setup starts in the Claude Console. Open the Workload identity page at `platform.claude.com/keys/workload-identity`, click **Connect workload**, and select **Custom OIDC**. The wizard walks through three steps and creates each resource: it registers the federation issuer, creates a service account, and creates a federation rule that maps the workload's SPIFFE ID to that account. A team that prefers scripted setup can send the same issuer and rule values to the Admin API instead.